**Which field on a user profile tells me ZDR was approved?**

*Question:* I'm new to this. I retrieved a customer's user profile from the Claude API and searched the JSON for "zdr", but found nothing. Where does Anthropic's approval show up?

*Answer:* The approval for zero data retention (ZDR) is reported as the status of the data retention exemption, at `programs.efs.features.data_retention_exemption.status`. When Anthropic has approved the end customer, this part of the retrieved user profile looks like this:

```json
{
  "programs": {
    "efs": {
      "features": {
        "data_retention_exemption": {
          "status": "active"
        }
      }
    }
  }
}
```

Only the value `"active"` lets you move that end customer's traffic to your workspace with ZDR. Any other value, or no status at all, means their requests stay in the workspace with 30-day retention.